# The `fallbacks` parameter in Message Batches requests

`fallbacks` is the Messages API parameter for server-side fallback. Claude's Message Batches API, which processes groups of Messages requests asynchronously, does not support it, and a batch request that includes `fallbacks` returns a validation error. Server-side fallback doesn't apply to batches, so refused batch requests have to be retried by other means.